A client knows it has read all of a project tag key's values when the cursor in a List Project Tag Values response is `null`. Until then the cursor is an opaque string that fetches the next page when passed as `page`. In this beta Claude Admin API endpoint for eligible Claude Enterprise organizations, that cursor field is `next_page`. The values themselves, `BetaProjectTagValue` objects sorted by lower-case form, arrive in the array named `data`.